`write:rbac_groups` is the additional scope that an Enterprise Admin API key needs, on top of `write:members`, to change a Claude Enterprise member's role to `managed`. A managed member's permissions come from the custom roles attached to their groups, which is why the group scope applies. Setting the role to `user` takes `write:members` alone. This Anthropic Python SDK call requires both scopes:

```python
import anthropic

client = anthropic.Anthropic()

user = client.organization.users.update("user_01AbCdEfGhIjKlMnOpQrSt", role="managed")

print(f"role: {user.role}")
```